A shift supervisor remembers that last Tuesday's report flagged the production count as not yet settled. He wonders whether that caution survives once the day becomes a dot on a chart. It does in the claude-for-manufacturing plugin, part of Anthropic's claude-plugins-official repository. The pulse day record, which stores one row per site per production day for the dashboard's trend panel, has a required boolean named `output_provisional`. It is true when any match behind the day's totals rests on a normalization that nobody has approved.

```yaml
actual_qty: { each: 1502, box12: 509 }
output_provisional: true
```

Under the contract, a true value means that the output point carries the provisional mark, just as the day's report did. The run writes the flag at emit time from the report that it has just computed, so later runs can read it back when they draw the trend.